**Showing and hiding tools is possible, rewriting them is not**

One of the two beta headers for changing Claude's tools between turns works by reference only. With it, a `tool_addition` block surfaces a tool already declared in `tools[]`, and a `tool_removal` block withdraws one. Giving `get_weather` a different description or schema under that same name is out of reach, because only the other header, `inline-tools-2026-09-15`, lets a block do so. The by-reference header is `mid-conversation-tool-changes-2026-07-01`.